The Default Workspace on Claude Platform is usable by every service account and by every user whose organization role allows API access, in addition to any workspace they have been added to. Because Files API files are accessible across their workspace, files that must stay separate belong in a workspace of their own and should be accessed only with keys scoped to that workspace.